Leaving `max_tokens` out of a Claude API request, or omitting `model` or `messages`, gets the request rejected because all three parameters are required. The same rejection follows when the body is malformed JSON, when a value has the wrong type (a string in place of an integer, for instance), or when `messages` is present but empty. Each of these mistakes returns HTTP 400 with the error type `invalid_request_error`.